A contracts team lead is weighing whether a newer model marks up agreements better than the one her team uses now. She distrusts demos and wants to hear from lawyers who compared edits without knowing which model wrote them.

Anthropic's Claude for legal teams page quotes a customer that ran that kind of comparison on redlines, the marked-up edits to a draft. The customer said: "Claude Fable 5 feels materially different. In blind review, our lawyers found its redlines matched or beat our current model every time." The claim is that customer's own, it concerns Claude Fable 5, and the comparison was against the model the customer was using at the time, judged by its lawyers in blind review.